**`delegation_result_policy` in `ccr_agent_updated`**

`delegation_result_policy` is an optional field on the Compliance API activity `ccr_agent_updated`. It gives a Claude Code agent's review policy, after the update, for Claude Tag tasks that use a member's personal connectors. Its values are:

- "choice": each member chooses.
- "review": members review every result.
- "direct": reviewing every result is not offered.
- "default": the update removed the agent's own value.

Owners set the policy for the whole organization, on the organization-level agent. It takes effect only on the Enterprise plan, and the field is present only when the update included it.